A team building a meal-planning app sends customers to Claude to approve paying for their own usage. Some people reappear in the app minutes later, and the server never received a callback. The team wants to know what went wrong.

In linked billing, part of Claude Platform OAuth (in beta), three cases produce no callback. The person closed the approval page, the `request_uri` had expired, or the `request_uri` was already used. A `request_uri` expires 10 minutes after the app creates it, and each one works once. For an expired or reused `request_uri`, the approval page displays an error and doesn't send the browser back to the app.

The app can't tell which of the three happened. The fix is the same for all of them: create a new pushed authorization request and send the person to approve again.